Cleaning up an overcautious Claude Fable 5.2 agent involves three edits to its context. Delete stale memory notes, such as "never retry", once they no longer apply, because the model keeps following them. Write out the routine steps it may take without approval, since a general instruction to act more freely is too vague. Remove or narrow stopping conditions that aren't needed, such as "stop and review at the first error", which can block autonomous work. Risky or irreversible actions still go through your own confirmation step.